Turning a finished `lesson.json` into the full set of editable Word documents takes one shell command rather than one command per document, and Claude is told to issue it within the same turn:

```bash
bash scripts/render_all.sh lesson.json "$OUTPUT_DIR"
```

The files land in `$OUTPUT_DIR`. This is the render step on the Word path of `k12-lesson-plan-creation`, the skill in anthropics/k12-teacher-skills that builds standards-aligned lesson plans for K-12 teachers.